Counsel for a software company has decided that a demand to a large customer deserves tracking, and he wants to know what changes on disk and whether the drafts will still be easy to find. In the `litigation-legal` plugin of Anthropic's claude-for-legal repository, the `demand-draft` command offers to create a matter (a portfolio-tracked dispute) after drafting a letter. If he accepts, two things happen. A matter row goes into `matters/_log.yaml` carrying this field:

```yaml
source: demand-letter
```

In addition, `matters/[matter-slug]/matter.md` links back to the demand letter's folder under `demand-letters/`. The log row records that the matter began as a demand letter, and the link means the drafting history stays with the letter while remaining reachable from the matter file.